**Who pauses the agent, Claude or my server?**

*I'm whiteboarding risk detection for our self-hosted Claude Managed Agents deployment and want the responsibilities right.*

Your server does the pausing, and Claude supplies the findings. For each new or changed session, a risk detection check goes through four steps:

1. Your server sends the session and the agent's setup to Claude.
2. Claude sends findings back to your server.
3. If automatic pause is turned on, your server pauses agents that have several high-risk sessions.
4. Your server gives your team the results and alerts.

Step 3 is conditional: it applies only when automatic pause is on. On your whiteboard, the three participants are your team, your server, and Claude.